**The beta Memories API: operations and base path**

The beta Memories API for Claude Managed Agents memory stores is a group of five operations: create a memory, list memories, retrieve a memory, update a memory and delete a memory. Every one of them lives under the same path, in which `{memory_store_id}` identifies the memory store being worked on:

```
/v1/memory_stores/{memory_store_id}/memories
```

Create and list call this path directly. Retrieve, update and delete extend it with `/{memory_id}` to reach one memory.